A regional sales manager whose company has a Claude Enterprise plan hands research tasks to Claude from her work laptop. Between client visits she opens the Claude mobile app to start another one and cannot find the option. The website does not offer it either.

She has been using Claude Cowork, which executes multi-step tasks on a user's behalf. Cowork is available on the web and in the Claude mobile app, subject to the organization's settings. On Enterprise plans the setting is "Cowork in the cloud", which is off by default, and an Owner must turn it on. She should ask an Owner to enable it. If she holds a custom role rather than a built-in one, she also needs the Cowork in the cloud capability. Work on local files or desktop applications still requires the Claude Desktop app.